**Mental-model check: is the Claude API prompt cache one all-or-nothing blob per request?**

No. It has three tiers that follow the order in which a prompt is rendered: tool definitions first, then the system prompt, then messages. A change invalidates the tier it belongs to and every tier after it, while the tiers before it stay cached. An edit at the messages level therefore leaves tools and system intact. An edit at the system level costs system and messages but keeps tools. An edit at the tools level costs all three. When you want to predict what a parameter change will do, work out which tier it lands in: everything from that tier downward is rebuilt, and everything above it can still be read from cache.